**Q: Okay, I've packed a Zoom screen share frame's Y, U and V planes into one OpenCV matrix. What's left to get an actual image file on disk?**

Two OpenCV calls remain, as shown in the Windows Meeting SDK example from the partner-built Zoom plugin for Claude (anthropics/knowledge-work-plugins). The example converts the assembled I420 matrix, `yuvFrame`, to BGR with `cv::cvtColor` and the code `cv::COLOR_YUV2BGR_I420`, then saves the result with `cv::imwrite`. The frame size used to build the matrix comes from `GetStreamWidth()` and `GetStreamHeight()` on the `YUVRawDataI420` frame, here named `data`.

```cpp
int width = data->GetStreamWidth();
int height = data->GetStreamHeight();
// ...assemble yuvFrame from the Y, U and V planes...

cv::Mat bgrFrame;
cv::cvtColor(yuvFrame, bgrFrame, cv::COLOR_YUV2BGR_I420);
cv::imwrite(filename, bgrFrame);
```